**Fastest way to unstick a live conversation after a thinking-block rejection?**

*A user's Claude Opus 5.6 session is frozen on "The block is bound to a different conversation." What are my options right now?*

The Claude API gives you two immediate recoveries. You can strip the affected thinking blocks and retry once: remove the named block and all later ones, or every thinking block if the history holds `role: "system"` messages or two same-role messages in a row. Or you can resend under the beta `thinking-binding-controls-2026-08-01` with the drop setting:

```
anthropic-beta: thinking-binding-controls-2026-08-01

thinking: {type: "adaptive", block_binding: {prefix_mismatch_behavior: "drop_block"}}
```

Whichever you choose, follow up by fixing the code that builds your requests. The error appeared because it changed the system prompt, the tool list or an earlier message, and it needs to stop doing that.